**Do Managed Agents transcripts disappear when the work is done?**

*Quick one: Claude Managed Agents and ZDR. Covered or not?*

Not covered, with one exception. Claude Managed Agents, which is in beta, is not eligible for zero data retention (ZDR). The single exception is self-hosted Managed Agents under Legacy ZDR.

Sessions in Managed Agents are stateful resources. A session's transcript persists after the agent finishes its task, and it remains until you delete it. If you want a transcript gone, deletion is a step that you take yourself, so build it into whatever process manages your sessions.